**System prompt requests for regular updates**

A system prompt instruction asking Claude for regular updates is the alternative to turn-scoped reminders. Turn-scoped system messages are a beta feature (`mid-conversation-system-clear-at-2026-08-21`): `system` entries in `messages` with `"clear_at": "next_user_message"`, which an agent loop can send after several silent tool-calling steps. Where they aren't available, the system prompt carries the request instead, so that users stay informed during long agent turns. Anthropic's guidance "Keep users informed during long turns" gives the line to use for Claude Fable 5.2.